**In most APIs I've used, nulling a field clears it. I sent `workflows: null` in an update to shut off dynamic workflows on my Claude Managed Agents (beta) agent, type `multiagent_20261001`. Done?**

You got the opposite result. For `multiagent_20261001`, an update carrying `workflows: null` enables dynamic workflows, the feature that lets the agent start workflow runs for work with many pieces. Null never means "off" on this type. Send it while creating the agent, or while switching an agent to this type, and workflows are left enabled as well.

To turn them off, send the explicit value:

```
workflows: {"type": "disabled"}
```

After that, later updates can leave `workflows` out and it stays off. Another `null` in an update would switch it back on.